A nonprofit's grants officer finds that one to-do belongs on the finance board rather than the programs board, should sit beneath a larger application item, and needs two colleagues watching it.

The Asana REST API changes these relationships with POST actions on `/tasks/{task_gid}`, listed in the asana-api skill's reference in anthropics/claude-tag-plugins. `addProject` takes `project`, with optional `section` and `insert_before`/`insert_after`. `removeProject` takes `project`. `addFollowers` and `removeFollowers` take `followers`, given as user gids (Asana's string identifiers). `setParent` takes `parent` and optional positioning. Afterwards, `GET /tasks/{task_gid}/projects` shows the projects the task belongs to.

```
POST /tasks/TASK_GID/addProject
{"data": {"project": "FINANCE_PROJECT_GID"}}

POST /tasks/TASK_GID/removeProject
{"data": {"project": "PROGRAMS_PROJECT_GID"}}

POST /tasks/TASK_GID/setParent
{"data": {"parent": "APPLICATION_TASK_GID"}}
```